**Our team chats with Claude Fable 5 on claude.ai all day, and a colleague says it runs with built-in instructions from Anthropic. True? And where would I find the wording?**

Your colleague is right. On claude.ai and in the Claude apps, Claude Fable 5 runs with a system prompt, meaning a set of instructions given to the model. Anthropic makes the text public in the Claude Platform release notes, under the system prompts section:

https://platform.claude.com/docs/en/release-notes/system-prompts/overview#claude-fable-5

The `#claude-fable-5` anchor at the end takes you to the entry for this model. Check that you are reading about the version you care about, because Claude Fable 5 (released June 9, 2026) is now a legacy model and Claude Fable 5.2 is the current Fable model.